**Before Claude picks between my `search_flights` and `check_calendar` tools, I'd like it to weigh the options. Is reasoning compatible with tools on the Claude API?**

Yes. Thinking, the mode in which Claude reasons before it answers, works alongside tool use in the Messages API. It helps in two places: choosing which tool to call, and making sense of what the tool returns. On Claude Opus 5.6 (`claude-opus-5-6`), adaptive thinking is always on, and the model decides when and how much to think.

Two limits apply. Manual extended thinking (`thinking: {"type": "enabled"}`) supports only a `tool_choice` of `auto` or `none`. Also, during tool use you must return the last assistant message's `thinking` blocks to the API with your tool results.